**Personal key**

A personal key is a kind of Claude API key that users have been able to create in the Claude Console since August 27, 2026. It acts as the user who created it and has that user's permissions. Its lifetime follows the creator's membership: when that person leaves the organization, the personal key stops working.